# Case study: what came back and what went missing

This hypothetical case concerns a self-hosted Claude Managed Agents deployment with workload authorization grants (WAG), the beta feature in which the server signs a grant for an agent and trades it for an OAuth access token. The link to each MCP server is a `wag` credential in a vault.

**Timeline.** On Monday the team backed up and upgraded. During the week it changed the signing key, deleted an unused credential, added a `wag` credential for a ticketing MCP server, and stopped a reporting agent's access. On Friday it rolled back to a release that also has grants and restored Monday's backup.

| What the team found | Explanation | Correct handling |
|---|---|---|
| The earlier signing key was configured again | An old release's files can hold an earlier key and access that was later removed | Repeat those changes in the files before starting the old release |
| The ticketing credential was gone | A restore can remove a `wag` credential, and sessions then call its MCP server with another credential or none | Replace the missing credential |
| The deleted credential had reappeared | The restore undid a change made after the backup | Repeat every deletion made since the backup |
| The reporting agent had access again | The stop happened after the backup | Stop the agent's access a second time |

**What went right.** Before rolling back, the team had saved the API's record of each active `wag` credential. When an error advised deleting one of those credentials, the operator declined. Credentials with saved records, and their vaults, stay in place even when an error says otherwise.